**How do I point Claude at a particular page?**

*My UI lets people type "explain the table on page 12" about an uploaded PDF. Before shipping I want to tell users where that number should come from.*

Tell them to read it from their PDF viewer. The best practice for Claude's PDF support is to use logical page numbers, meaning the ones that the viewer displays, whenever a prompt refers to specific pages. If a user is looking at the table and the viewer shows page 12, then "page 12" is the reference to send in the `text` block of the Messages API request. A short hint beside your input box, such as "use the page number shown in your PDF viewer", is enough.